**A slide deck is just text and pictures, so it can't do any harm to open one from a stranger and let Claude work on it, can it?**

It can. Use Claude for PowerPoint only with files you trust. A file from an external source can contain hidden instructions, known as prompt injections, that are written to steer the add-in rather than to be read by you. Such instructions can manipulate Claude for PowerPoint into extracting data, modifying records, or performing destructive actions. The add-in does ask you to confirm when Claude proposes a risky operation, and you should read those confirmations closely, but the guidance to stick to trusted files still stands.